**Q: I'm new to the Zoom Meeting SDK on Windows. Is there a way to record a meeting straight to the computer, and what format do I get?**

Yes. The Meeting SDK calls this local recording, and it is handled by an interface named `IMeetingRecordingController`. According to the Windows local recording guide in the meeting-sdk skill of the partner-built Zoom plugin for Claude (in the anthropics/knowledge-work-plugins repository), local recording saves the meeting's video and audio to the local disk as MP4 files. Your C++ app works with the controller to check permission, start the recording and stop it, and it registers an event listener to hear about status changes and the conversion of the recording to MP4.